**Recognizing an AWS-scoped Claude Console session**

A user who arrives at platform.claude.com by signing in from the AWS Console sees the familiar standard Claude Console, because Claude Platform on AWS relies on that same site. The contents are scoped to the Claude Platform on AWS organization. A visible sign of this kind of session sits at the bottom-left of the sidebar, where an indicator reads **Account managed by AWS**.